**What `tool_removal` changes and what it leaves alone**

`tool_removal`, a block from mid-conversation tool changes (beta) in the Claude Messages API, withdraws a custom tool so that Claude stops calling it. You keep the tool's definition in place. Async calls already made to the tool continue to accept late results, which are results sent after a call's first one. Not every model has mid-conversation tool changes. On a model without them, respond to each further call with a `failed` result saying that the tool is no longer available.